One incident can require several responses on a Claude Enterprise research preview MCP tunnel. Suppose a Beta token and a host could both be exposed: you handle the token under one case and the host under another, without stopping at the first match. The cases to check are an exposed Beta token, an exposed Tunnels API key, cluster, host, or Owner's account, and anything else exposed. This rule of following every applicable case holds for tunnels whose page shows a **Beta token** or says "Use connect tokens for this tunnel."